**`[]anthropic.ToolUnionParam` set up for programmatic tool calling plus examples**

This `Tools` value for Anthropic's Go SDK has two entries. `OfCodeExecutionTool20260120` declares code execution. `OfTool` defines `lookup_order`, which takes a required string `order_id`, opts into programmatic tool calling with `AllowedCallers`, and supplies one sample input with `InputExamples`. It works on the Claude API without any beta header.

```go
Tools: []anthropic.ToolUnionParam{
    {OfCodeExecutionTool20260120: &anthropic.CodeExecutionTool20260120Param{}},
    {OfTool: &anthropic.ToolParam{
        Name:           "lookup_order",
        Description:    anthropic.String("Look up an order by id. Returns it as JSON."),
        InputSchema:    anthropic.ToolInputSchemaParam{Properties: map[string]any{"order_id": map[string]any{"type": "string"}}, Required: []string{"order_id"}},
        AllowedCallers: []string{"code_execution_20260120"},
        InputExamples:  []map[string]any{{"order_id": "A-1001"}},
    }},
},
```